**Scope of the preserved-thinking check**

The preserved-thinking check looks at three parts of a Claude API request:

- the top-level `system` prompt,
- the set of `tools`,
- every message that precedes the `thinking` block.

A block's `signature` recorded these parts when the block was produced. When the transcript is sent back, the API derives the record again from the client's request and requires the two to match. The check runs on models with preserved thinking, among them Claude Fable 5.2, Claude Mythos 5.1 and Opus 5.5+.